The `competitors` skill and its `/competitors` command are part of the AppFollow AI Toolkit plugin in the Claude marketplace. They find an app's real competitors in one region, and the skill can do so on one or both platforms. The competitors that the user chooses are added to tracking. A competitive audit follows, covering share of search across live store results, newly discovered rivals, category position and 30-day rating velocity.